A clinical statistician hears teammates describe research tools in their Claude chats and can't tell whether she has them too. She has been opening new chats and guessing.

There is a direct way to check. The tools come from Claude Science, which is part of Claude and adds tools for scientific research to chats on web, desktop, and mobile. Going to claude.ai/science shows whether Claude Science is on.

If it is off, what she does next may depend on her plan. On Team and Enterprise plans, a person who can't add Claude Science should ask an Owner. Her company is on a Team plan, so if she is unable to add it herself, she sends the request to an Owner. Hunting for a download won't help, since the standalone Claude Science desktop app has closed.